The finance team at an architecture firm gets a monthly spreadsheet of Claude usage and cost per employee, plus an activity overview. This month the email column is blank and the overview tab has no rows, yet the export job reported success.

The job reads the Claude Enterprise Analytics API, available under `client.beta.organization.analytics` in Python spelling and called with a scoped key that the primary owner creates in claude.ai. Its upgraded SDK sends API version `2026-10-21` by default, and on that version two old fields are gone without an error:

| Endpoints | Old field | New field |
| --- | --- | --- |
| Per-user usage and cost reports | `actor.email` | `actor.email_address` |
| Activity summaries | `summaries` | `data` |

The developer changes the export to take each person's address from `actor.email_address` and to iterate over `data` in the activity summary response.